**The batch object in the Message Batches API**

When a program submits a group of Messages requests to Claude through the Message Batches API, it follows the work through an object that represents the whole batch. In the Claude Cookbook's batch processing tutorial of October 8, 2024, written for the Anthropic Python SDK, that object is a `BetaMessageBatch`. A fresh copy comes from `retrieve` in the SDK's beta namespace, and its `processing_status` attribute gives the batch's current state:

```python
batch = client.beta.messages.batches.retrieve(batch_id)
print(batch.processing_status)
```

Here `client` is an `anthropic.Anthropic()` instance and `batch_id` is the ID returned at submission.

The tutorial's output showed nine fields, which can be read in three groups:

- Identity: `id`, and `type`, whose value was `message_batch`.
- Time: `created_at`, `ended_at`, `expires_at` and `cancel_initiated_at`.
- Progress and output: `processing_status`, `request_counts` and `results_url`.

Some of these values were present from the start. The example batch had a `created_at` of 2024-10-08 00:46:30.694748 UTC and an `expires_at` of 2024-10-09 00:46:30.694748 UTC, a gap of exactly 24 hours.

Two others were filled in only at the end. While the status read `in_progress`, both `ended_at` and `results_url` were `None`. After the status reached `ended`, `ended_at` held a timestamp and `results_url` held an address of the form `https://api.anthropic.com/v1/messages/batches/{batch_id}/results`. For the example batch, that address was `https://api.anthropic.com/v1/messages/batches/msgbatch_01GgqTz9XzriGNHzTSGZsJJ8/results`.